# How to write a deprecation proposal for an MCP specification feature

SEP-2596, a Final Process SEP created on 2026-04-17, set the rules for retiring features of the Model Context Protocol (MCP) core specification. These steps follow the policy as accepted; later changes appear in the current specification and its changelog.

**1. Check that the feature qualifies.** You MAY propose deprecation when one or more of these is true:

- Another feature has superseded it and covers the same use cases.
- It carries a security, privacy, or interoperability risk that cannot be mitigated in place.
- Ecosystem telemetry or SDK maintainer consensus indicates negligible adoption relative to the cost of maintaining it.

**2. Open a SEP.** Deprecation changes the specification, so it needs a SEP of its own, called the deprecation SEP. The remaining steps are its mandatory contents.

**3. Identify the feature.** Name it and link to its specification prose and, where applicable, its definition in `schema.ts`.

**4. Argue the rationale** against the criteria in step 1.

**5. Document the migration path**, or say explicitly that none is required. A named replacement MUST be Active in the revision where the deprecation takes effect. The replacement and the deprecation MAY ship in one revision, but the old feature is not deprecated while its replacement exists only in `draft`.

**6. Specify the minimum deprecation window.** This is how many months the feature MUST stay Deprecated before it is eligible for removal, and the number is at least twelve. Counting starts at the release of the revision that first marks the feature Deprecated, not on the day your SEP reaches Final. The floor can be shortened only through expedited removal for an active security risk, which needs Core Maintainer approval and still leaves at least ninety days.